**Resisting the urge to open a failing transcript**

An agent running repeated improvement rounds on a Claude-powered app may want to open a failed transcript and see what went wrong. The outer session driving the loop does not do that: for picking changes it works from scores. Transcript reading is delegated to an analyzer subagent that receives nothing outside the train split. With the roles separated this way, content from the held-out test set cannot shape an edit. In eval hill-climbing this separation is called the data-isolation guarantee.